**Where does my agent's code actually run in Claude Managed Agents? Is the model inside the sandbox too?**

No, the work is split across two places. Claude Managed Agents (in beta) provisions one container per session, and that container is the agent's workspace. A session is a single run of an agent. The container is where the agent's tools execute: bash commands, file operations and code.

The agent loop is separate from the container. It runs on Anthropic's orchestration layer. When your agent runs a shell command or writes a file, that action happens in the session's container, while the loop driving the agent stays on Anthropic's side. Because provisioning is per session, starting a second session gives you a second container.